**Q: Can admins stop Claude Desktop from handling claude:// links?**

Yes. Use the MDM key `disableDeepLinkRegistration`, a boolean that disables claude:// deep-link handling. An MDM key is the name of a managed setting as you deploy it through a plist or the registry. The name is phrased as a negative, so `true` is the value that turns the handling off. Claude Desktop v1.6889.0, released on 2026-05-08, added this key, which makes that version the first one to carry it. The same release also added `inferenceGatewayOidc`, a separate object key for the gateway SSO identity provider.